**Worked Example: Calling Voyage AI's Embeddings Endpoint with curl**

Suppose you want embeddings for two short strings and prefer to work from a terminal. The embeddings guide in Anthropic's Claude Cookbooks repository shows how to do this against Voyage AI's HTTP API, whose endpoint is `https://api.voyageai.com/v1/embeddings` and accepts POST requests. The API key must travel in the request header:

```bash
curl https://api.voyageai.com/v1/embeddings \
  -H "Content-Type: application/json" \
  -H "Authorization: Bearer $VOYAGE_API_KEY" \
  -d '{
    "input": ["Sample text 1", "Sample text 2"],
    "model": "voyage-2"
  }'
```

In the JSON body, `input` may be one string or a list of strings, and `model` names the model. Three further fields are optional: `input_type`, `truncation` and `encoding_format`.

The reply is a JSON object:

```
{
  "object": "list",
  "data": [
    {
      "embedding": [0.02012746, 0.01957859, ...],
      "index": 0
    },
    {
      "embedding": [0.01429677, 0.03077182, ...],
      "index": 1
    }
  ],
  "model": "voyage-2",
  "usage": {
    "total_tokens": 10
  }
}
```

Each entry in `data` pairs an `embedding` with an `index`. The object also carries `"object": "list"`, the `model` name, and a `usage` object that reports `total_tokens`, which is 10 for this request.

Because the request left `encoding_format` unset (its default is `None`), the embeddings arrive as lists of floating-point numbers. Setting it to `"base64"` would compress them to Base64 encodings, the only other format the guide says Voyage currently supports.

Each vector is a numerical representation of its string. Measuring the distance between the two, popularly by cosine similarity, indicates how related the texts are, and a smaller distance predicts higher relatedness.